**Decision guide: Messages API or Claude Managed Agents**

A developer can build with Claude in two ways: the Messages API or Claude Managed Agents, which is in beta. The central question is who runs the agent loop, the repeated cycle of requests and tool calls that moves an agent through a task.

| Question | Messages API | Claude Managed Agents (beta) |
|---|---|---|
| Who handles the agent loop? | You write it yourself | Managed Agents runs it for you |
| What else defines it? | You write each request | It runs tools, reads files you upload, and has prompt caching and compaction built in |

**Choose the Messages API when** you want to write each request yourself, along with any agent loop that your application needs. It is also the API to expect if you plan to follow the Claude Academy course on giving Claude the right context, because that course's lessons use it.

**Choose Claude Managed Agents when** you would rather have the loop and the tools run for you and a beta product is acceptable for your project. Managed Agents reads the files that you upload. It also includes two context features: prompt caching, which caches content that requests repeat, and compaction, which condenses context as a conversation grows.

Two short cases show the split. A developer who wants direct control over what goes into every request, and who is prepared to code the loop, fits the Messages API. A developer who wants to upload a set of files and have an agent work with them, without writing the loop, fits Claude Managed Agents.